A developer maintaining a library-catalog tagger wants to try prompts from the terminal with the `ant` CLI. Her application code passes a custom token function to the SDK, and she searches for a flag that does the same on the command line.

For Claude Models on Google Cloud (Anthropic managed), the Anthropic-run Claude API reached through a Google Cloud project, `ant` always gets its token from Application Default Credentials (ADC). It takes no token provider, no credentials object and no setting to skip authentication. Her fix is to set up ADC, which for local development means:

```bash
gcloud auth application-default login
```

Routing has a similar limit. The CLI doesn't send requests for this offering to `--base-url` or `ANTHROPIC_BASE_URL`. The matching flag is `--google-cloud-base-url`, and the CLI uses this offering only when the project, workspace ID or location is set.